# Index: Which Skill Covers Which StoreConnect Liquid Tag

StoreConnect storefront templates are written in Liquid, where a tag such as `{% query %}` is an instruction inside a template. The StoreConnect Agent Skills plugin in the Claude marketplace spreads its coverage of tags across five skills. This index goes from tag to skill.

- **`{% query %}`, `{% paginate %}`, `{% update %}`:** These fall under `storeconnect-liquid`, the skill for writing template logic and reading record data. It also covers Drops, with their exact attributes, and search pages.
- **`{% cache %}`:** The tag is listed under `storeconnect-liquid`. Cache key design and invalidation are topics of `storeconnect-debug-performance`.
- **`{% component %}`:** Two skills name it. It is one of the tags in `storeconnect-liquid`, while `storeconnect-components` covers the tag together with its reload events.
- **`{% context %}`:** This tag concerns state that survives a reload, and it belongs to `storeconnect-components`. That skill's subject is reloadable components and storefront interactivity, including lazy and deferred rendering.
- **The debug and timer tags:** Both are in `storeconnect-debug-performance`, which is about instrumenting and speeding up Liquid. Its other topics include the web Console, drop and record introspection, and the cost of collections and pagination.
- **The form tag:** `storeconnect-forms` covers it, along with registered form names and usable fields for forms such as login, register, account, add-to-cart, cart, the four checkout steps, vouchers and promo codes.
- **Action tags such as params and variables:** These are part of `storeconnect-controllers`, which deals with server-side logic around a page request, the before/after/final phases and the registered controller/action key rule.